**I teach both algebra and biology. Can I use the `k12-check-for-understanding` skill for both, or is it tied to certain subjects?**

It applies to algebra but not biology, because `k12-check-for-understanding` is for math only. Its scope covers arithmetic, fractions, ratio and proportion, geometry, algebra, functions, statistics and probability, calculus, and CCSS-M codes. For ELA, science or social studies, the skill tells Claude to set it aside and help as it normally would, without naming the skill to the teacher. When the subject of a request is ambiguous, Claude is told to ask during Step 1, the skill's clarifying step.